The on-call developer for a chat application notices that her Model Context Protocol (MCP) client calls `tools/list` all night, even when nobody is using the app. A teammate had set a background timer that fires whenever the server's stated cache lifetime runs out.

That timer misreads the field. MCP proposal SEP-2549 (created 2026-04-09, Final) defines `ttlMs`, a lifetime in milliseconds, as a freshness hint, and says clients SHOULD NOT treat it as a polling interval that triggers automatic background refetches. The intended pattern works on demand: when the client needs the list, it checks whether the cached copy is still fresh and re-fetches only if it is stale. She removes the timer and moves the check to the place where tools are looked up. If her team had kept polling, the implementation SHOULD apply jitter and backoff. The current MCP specification takes precedence over this historical proposal.